**Why doesn't Security Center just check `oauth_conditional_access` on its own? It checks SSO automatically.**

Anthropic has no way to read that setting. `oauth_conditional_access` is a manual control in claude.ai Security posture (the page headed Security Center), and manual controls cover settings Anthropic cannot see, for example ones that live in another vendor's console. An automatic control like `sso_enabled` differs because its current value can be checked against the recommendation.

A person therefore decides a manual control's result, by recording an attestation on the Security posture page: a statement of how the organization stands on that control. While no attestation is in effect, a manual control's result is Not attested (`not_attested`).